Minutes Conversation Memory puts consent provenance in every file it produces and applies sensitivity gating that AI agents must respect. According to its Claude marketplace listing, the plugin also produces diarized speaker labels, which show who said what, together with structured action items and decisions. Policy-safe search runs over the markdown files that the user owns.